An operations manager at a growing logistics firm has built a separate automation for each recurring task. Whenever the company revises a procedure, one of them stops working, and unusual requests trip them all up. He wonders whether others have hit the same wall.

OffDeal, an AI-native investment bank, did. Anthropic's case study reports that before OffDeal adopted the Claude Agent SDK, each workstream had its own dedicated agentic workflow: one for seller lists, another for buyer lists, another for confidential investment memorandums, and so on. CEO Ori Eldarov explained the weakness: "Each individual API call was smart. But because we had to define the best way to solve a certain problem in advance, if we came across a problem outside the predefined instructions, the models did very poorly." Every change to a standard operating procedure broke the corresponding workflow. OffDeal later consolidated these workflows into one general-purpose agent, Archie.